A DevOps contractor has cloned anthropics/claude-for-legal for a client whose contracts live in Ironclad and Google Drive. He needs to know which settings to supply to get the renewal-alert agent deployed.

The Renewal Watcher template takes an API key and the URLs of the MCP connectors that reach the contract stores, followed by one script:

```bash
export ANTHROPIC_API_KEY=sk-ant-...
export IRONCLAD_MCP_URL=...
export GDRIVE_MCP_URL=...
# Optional — enable in the manifest if your signed agreements live here
export IMANAGE_MCP_URL=...
export DOCUSIGN_MCP_URL=...
../../scripts/deploy-managed-agent.sh renewal-watcher
```

For this client the first three exports suffice. `IMANAGE_MCP_URL` and `DOCUSIGN_MCP_URL` are optional, and if signed agreements live in iManage or DocuSign, those connectors also have to be enabled in the manifest. The script uploads skills, creates the leaf workers and calls `POST /v1/agents` with the resolved config.